**I'm designing a new course from nothing. Will AI Fluency for educators help at the planning stage, or does it only deal with handouts and slides?**

It covers planning too. The Claude Academy course "AI Fluency for educators" teaches you to apply the 4Ds of the AI Fluency Framework, which are Delegation, Description, Discernment, and Diligence, to three course design tasks. You identify the essential course content, you map the learning journey, and you articulate measurable learning objectives. Producing materials such as slides and study guides is a separate learning outcome of the same course, so someone starting a brand-new course gets guidance on both the design and the materials.